**Q: Before I add AI Agents for GoHighLevel to Claude, I'd like to know what's in the box. How many skills come with it, and what are they called?**

The MakeBox plugin AI Agents for GoHighLevel includes eight skills:

- `create-ai-agent` creates a new agent.
- `more-gohighlevel-tools` reads or changes other parts of GoHighLevel.
- `review-agent-answers` checks how an agent really answers customers.
- `set-agent-actions` gives an agent an action or changes one.
- `set-agent-hours` sets when an agent may answer or follow up.
- `show-ai-agents` lists the agents and explains them.
- `switch-agent-mode` turns an agent on, off or to suggestion mode.
- `write-agent-instructions` writes, improves or changes an agent's prompt.

Seven of the eight deal with AI agents. The exception is `more-gohighlevel-tools`, which handles the rest of GoHighLevel.